# A glossary of ChatAndBuild's vocabulary

Anthropic's case study of ChatAndBuild, a no-code platform that uses Claude to build AI applications from natural language, relies on several distinctive phrases. Most come from Founder and CEO Christel Buchanan.

**Three seemingly impossible challenges.** This was Buchanan's label for the company's founding problems. One was giving a grandmother in rural Thailand, working in her native language, the building power of a Stanford CS graduate. Another was making AI agents that learn, remember and gain value with time. The last was reaching very large scale without giving up safety or performance.

**Cognitive assets.** Buchanan used this term in that scale challenge, asking how to support millions of them. It returns in her idea of insurance products for cognitive assets.

**Cognitive derivatives.** These are financial instruments based on agent performance, which Buchanan said ChatAndBuild was creating. AI agent futures markets were one possibility she asked people to imagine. She also said, "Linguistic diversity is becoming a competitive advantage, challenging English dominance in AI."

**Built-in economic advantage.** The case study applied this phrase to non-English speakers. Its argument was that dense languages use tokens more efficiently, so the same spending yields richer agent training, more complex context and longer conversation histories.

**Entrepreneurship enablement engine.** Buchanan said Claude turned ChatAndBuild into this from a development platform, opening entrepreneurship to anyone with domain expertise. Her three examples were a financial analyst creating DeFi strategy agents, a therapist monetizing therapeutic AI agents and a fitness trainer building personalized workout applications.